The k12-teacher-skills rubrics, in the GitHub repository anthropics/k12-teacher-skills, are published openly by Learning Commons and Anthropic. The two organizations call them "a living framework": the criteria rest on extensive literature review and expert input, and the authors intend to revise them as the field learns more and receives feedback. Open publication is meant to let other developers, researchers and AI-in-education practitioners inspect the standards, reuse them and help improve them.